An office manager has been asked to get flowers to the meeting room for a colleague's farewell. He has found a bouquet he likes while chatting with Claude, and now he wants to know where he actually places the order: in the conversation, or somewhere else?

With Glovo in Claude, the purchase is finished on Glovo. The Glovo listing in the Claude marketplace states: "When you're ready to order, Claude takes you directly to the Glovo app or website to complete your purchase." The work is split in two. Finding the item happens in Claude, where he asks in his own words, refines the results and views live availability, prices and store details. Ordering happens afterwards on Glovo's side. Once he has settled on the bouquet, Claude takes him to either the Glovo app or the Glovo website, and he completes the purchase there.